The inventory-planner skill in Anthropic's Small Business plugin defines a seasonal factor for businesses with a year or more of sales history (its threshold is at least 400 days). Claude compares the upcoming planning window with the same calendar window last year, per item or per category:

```
seasonal_factor = units_sold(same window, last year) ÷ units_sold(trailing 28d, last year)
```

The factor is applied to the sizing velocity, which is the 28-day sales rate, and to the stockout velocity when projecting into the season.